`ANTHROPIC_BASE_URL` in a Claude Code self-hosted session is the API base URL that the child Claude Code process will use. The control plane delivers it per session, and it is normally `https://api.anthropic.com`. A wrapper script on the runner should not override it, because the session's inference credential is an Anthropic-issued OAuth token that other providers don't accept. Self-hosted environments are in public beta on Team and Enterprise plans.